**Keeping inherited environment variables in Agent SDK sessions**

Passing one extra variable to a TypeScript Agent SDK session drops the inherited ones unless you copy them in, because the object you pass becomes the whole subprocess environment. Spreading `process.env` first preserves them. Python code needs no such step, since the Python Agent SDK layers your values over what the process inherited. The option in both languages is `env`. This TypeScript example enables Claude's todo-list tools while keeping the existing environment:

```typescript
options: {
  env: { ...process.env, CLAUDE_CODE_ENABLE_TODO_TOOLS: "1" },
}
```